**Splitting an `anthropic` Python SDK 1.x upgrade into tickets for platform teams**

In a larger organization, part of the move from `anthropic` 0.x to 1.x falls to people who do not write Claude API calls. The search results gathered at the start can be divided into tickets like these.

**Ticket 1, build and release.** Locate any Python 3.9 floor, since 1.x requires 3.10 or later. The strings are `requires-python`, `python_requires`, `python-version`, `py39` and `3.9`; the places are manifests, CI config, `tox.ini`, `noxfile.py`, `.python-version` and `Dockerfile`. Raising the floor is the project owner's decision. Also list the pins to change: `anthropic` in manifests and lockfiles, and `httpx-aiohttp` or `httpx_aiohttp`.

**Ticket 2, observability and test infrastructure.** The 1.x SDK sends requests through `httpx2`, a fork of `httpx`, so tools that patch `httpx` lose sight of SDK traffic and give no warning. On the tracing side, find OpenTelemetry's `HTTPXClientInstrumentor` (from `opentelemetry.instrumentation.httpx`) and Sentry's `HttpxIntegration`. On the mocking side, find `respx`, `pytest_httpx` or its `httpx_mock` name, `vcr` and `MockTransport`.

**Ticket 3, configuration.** Custom headers reach the SDK through `default_headers`, `extra_headers` or `ANTHROPIC_CUSTOM_HEADERS`. Inspect each header map for one header written in two casings and for values whose type is `bytes`.

**Shared acceptance step.** All tickets link to a single saved hit list. Each team ticks off its own lines as edits land, and the upgrade is verified by running the original searches again once every ticket is closed.